**Does it matter how the key reaches the SDK client?**

Passing a Claude API key in code or setting it in the environment leads to the same header in the Anthropic SDKs for API version `2026-10-21`: `Authorization: Bearer <key>`. That header is not new to the Python, TypeScript, C#, Java, PHP and Ruby SDKs, whose `auth_token`, `authToken` or `AuthToken` option already used it. The key sources covered are the `ANTHROPIC_API_KEY` environment variable, the Java system property `anthropic.apiKey`, and the client option itself: `api_key` (Python), `api_key:` (Ruby), `apiKey` (TypeScript, PHP, Java), `ApiKey` (C#) and `option.WithAPIKey` (Go).